The finance lead at a design agency has been asking department heads by email whether they have looked at the Claude cost report before the monthly budget meeting. The replies are slow and vague.

An administrator can answer this from the Claude Compliance API instead. Its activity feed, `GET /v1/compliance/activities`, contains a `platform_cost_report_viewed` entry to record that the cost report was viewed.

```
GET /v1/compliance/activities?activity_types[]=platform_cost_report_viewed
```

This activity has no fields of its own beyond the common set: `actor`, `id`, `created_at`, `organization_id` and `organization_uuid`. That is enough to see who opened the report and when, but the entry holds no spending figures. Results are paginated, and a page can be shorter than `limit` while more remain, so the administrator keeps requesting pages until `has_more` is `false`.